Train/test mean agreement is the baseline test of whether an eval's split is sound. After the baseline run of a Claude API application, compute the mean score on the train cases and the mean on the held-out test cases. The two should agree within noise. If they don't, re-draw the split before round 1 of the hillclimb, the iterative process that makes changes using the train cases. The split itself is drawn at random and stratified by `tags[0]`.